Workflow runs, the multi-agent executions behind dynamic workflows in Claude Managed Agents (beta), have no start call in the API. The developer's part is to describe the work in a `user.message` sent to the session. Two things then belong to the agent: it writes the workflow, and it decides whether the task warrants a run at all. An application steers that decision through the agent's `system` prompt, or by asking for a run in the message itself.